How quickly is someone really cut off? The developer of a charity-auction site needs to know, because a bidder just disconnected his Claude account with twenty minutes of bidding left.

Under signing in with Claude (beta, Claude Platform), disconnecting ends the sign-in connection, the lasting link between app and account. Each token then follows its own schedule, and it makes no difference whether the app or the user did the unlinking:

| Token | After the connection ends |
| --- | --- |
| Refresh token | Stops working at once |
| Access token | Stops working within a few minutes |
| ID token | Valid until it expires, 10 minutes after issue |

An ID token issued just before the bidder unlinked can thus remain valid for up to 10 minutes, so a valid ID token doesn't prove that the link is still active.